**The nightly job that crashes before step two**

Samuel runs an overnight code survey with the Python Claude Agent SDK. Some mornings the log shows an error result followed by a traceback, and the follow-up question to the helper agent never ran.

This is how a single-shot `query()` behaves: after yielding an error result, it raises in Python and throws in TypeScript. The fix is to wrap the loop in try/except (try/catch in TypeScript). Any session ID and subagent ID will already have been captured by the loop before the exception, so they remain available for resuming.

```python
session_id = None
try:
    async for message in query(prompt=prompt, options=options):
        if hasattr(message, "session_id"):
            session_id = message.session_id
except Exception as error:
    print(f"Session ended with an error: {error}")
```

Samuel captures the agent ID, found as `agentId: <id>` in the Agent tool result, in the same loop, then resumes only if both values are set.